A travel planning app launches one container per agent session and has to decide what each container runs at startup. Some sessions are one-off itinerary lookups. Others need saved traveler preferences, such as aisle seats, from earlier trips.

With Claude Managed Agents in a self-hosted environment, where tools run in the app's own containers, there are two entrypoints for a per-session container. One is the CLI command `ant beta:worker run`. The other is the SDK call `EnvironmentWorker(...).handle_item()` in Python, which services one already-claimed work item without polling.

The choice depends on memory stores, the Anthropic-held collections of memory files that a session can attach. If the session attaches any, `handle_item()` is required, because the SDK worker downloads and syncs stores and the `ant` CLI worker does not mount them. The one-off lookups can use either entrypoint. The preference-aware sessions need the SDK route, named `handleItem()` in TypeScript and `HandleItem()` in Go.